Local MCP servers can go on running in Claude Code 2.1.337 and later after an admin has disallowed them in the Enterprise Admin Console. The ones that survive are on the computer's managed `allowedMcpServers` list, and `allowManagedMcpServersOnly` makes no difference to that. They no longer get this pass once the admin puts an `allowedMcpServers` list in the console's JSON or fills in **Allowed plugin MCP servers**. This behavior describes the state in which **Allow local MCP servers** is off.